Whether a person is at the keyboard decides how the Anthropic CLI (`ant`) should authenticate when you want to avoid a static key. Unattended code in a container, on a server or in CI belongs on Workload Identity Federation. On a developer's own machine, a browser sign-in yields a short-lived token that is kept in an OAuth profile for the Claude API. That development-only route is started with one command:

```sh
ant auth login
```